# Scenario: a tutoring app outgrows its OpenAI SDK prototype

A small team built a study tutor with an OpenAI SDK and wanted to compare Claude models before committing. Anthropic's OpenAI SDK compatibility layer fit that stage, since testing and comparing model capabilities is what it is primarily for.

**Choosing candidates.** Twenty models were available. The Opus line offered `claude-opus-5-6`, `claude-opus-5-5`, `claude-opus-5`, `claude-opus-4-8`, `claude-opus-4-7`, `claude-opus-4-6` and `claude-opus-4-5-20251101`. Sonnet offered `claude-sonnet-5-6`, `claude-sonnet-5-5`, `claude-sonnet-5` and `claude-sonnet-4-6`, and Haiku offered `claude-haiku-5-5` and `claude-haiku-4-5-20251001`. The rest were `claude-fable-5-2`, `claude-fable-5-1`, `claude-fable-5`, `claude-mythos-5-2`, `claude-mythos-5-1`, `claude-mythos-5` and `claude-mythos-preview`.

**Running the comparison.** One module used OpenAI's Responses API, `POST /v1/responses`, which the layer does not support. The team rewrote it for Chat Completions at `POST /v1/chat/completions`.

**Planning the launch.** The product plan listed four needs, and the team checked each one.

1. *Switch teaching mode halfway through a session.* Through the layer, a late system or developer message doesn't keep its place; it is hoisted and joined with the others in the top-level `system` field. Mid-conversation system messages in the native Claude API do this job.
2. *Reuse a long course prompt with prompt caching.* The layer doesn't support caching, and the native API does.
3. *Read PDF handouts and cite them.* Anthropic points to the native Claude API for PDF processing and citations, along with thinking and prompt caching.
4. *Serve paying students for years.* For most use cases the layer isn't considered a long-term or production-ready solution.

All four answers led to the native Claude API, so the team kept the OpenAI SDK code for model comparisons and scheduled the product build on the native API.